`multiagent_20261001` is an agent `multiagent` type on self-hosted Claude Managed Agents 0.20.0 that an older release lacks. If it is still set when you redeploy the old release, that release refuses the agent's sessions or drops its subagents. While 0.20.0 is running, change the type to `coordinator`. For an agent with no subagents, remove `multiagent` from the agent instead.